**Q: Our insurance customers often chat for a long time: they ask about coverage, change details halfway through, request a quote, then come back with follow-ups. Do I need a separate, stronger model for those tangled conversations?**

You don't have to plan for a second model. Claude Opus 5.6, the model recommended as the starting point for a Claude customer support agent, is suited to even the most complex support scenarios. That includes the kind you describe, where the agent has to reason deeply across a long conversation with many steps. The same model also offers a balance of cost, accuracy and response time, which is why it is the default suggestion for support chat in general and not only for the hard cases.